**Don't launch if the fence is gone**

A build engineer starts Claude Code self-hosted runners on demand in Kubernetes. Last week a cleanup job deleted a network policy, and she worries that new runners would launch with no restrictions if that happened to theirs.

Once the egress rule for the self-hosted Agent Proxy (public beta) is applied, the `spawn-runner` hook, which starts on-demand runners, should start one only while the rule is in place. On Kubernetes the rule is the `claude-runner-egress` NetworkPolicy. She grants the orchestrator's account `get` on `networkpolicies` in the runners' namespace, then adds this to the hook:

```bash
timeout 10 kubectl -n claude-runners get networkpolicy claude-runner-egress >/dev/null || { echo 'egress policy check failed or timed out' >&2; exit 1; }
```

When the policy is missing or the lookup exceeds 10 seconds, the hook prints the message and exits with 1, a retryable status.